Job seekers using a résumé-polishing site see a counter of review rounds and a title for each job. Both come from Claude Managed Agents sessions, and the backend refreshes them on a timer, so they lag.

Two webhook types can trigger the refresh instead. `session.outcome_evaluation_ended` fires when the outcome grader, which evaluates the session's outcome, finishes one iteration. It marks a single round, so it suits the counter. `session.updated` fires when session properties such as the name or configuration change, which suits the title.

Subscribe the HTTPS endpoint to both in the Console under Manage -> Webhooks, then fetch the session by `data.session_id`, because payloads carry only the type and IDs. Delivery is unordered: `session.status_idled` may arrive before `session.outcome_evaluation_ended`. Webhook names also differ from SSE stream names, so a handler matching `span.outcome_evaluation_end` is using the wrong namespace.